**Q: Quick check before I configure my Zoom OAuth app: reading and updating account settings each accept either an admin or a master scope, yes?**

Yes. The granular OAuth scopes reference in the partner-built Zoom plugin, found in Anthropic's knowledge-work-plugins repository, lists the permission strings per Zoom endpoint and gives both suffixes for each call. "Get account settings" uses `account:read:settings:admin` or `account:read:settings:master`. "Update account settings" uses `account:update:settings:admin` or `account:update:settings:master`. Each of the two endpoints also appears in a second row of the table showing only its `:master` scope. Reading and updating remain separate scopes, distinguished by `read` and `update` in the name.